**I assumed both Claude Tag Slack resources in Terraform take the IDs I see in Slack. Is that true for the workspace one as well as the channel one?**

It's true only for the channel. In the Anthropic Terraform provider, `anthropic_beta_claude_tag_slack_channel` takes Slack's own workspace and channel IDs, passed in its `slack` argument.

The `anthropic_beta_claude_tag_slack_workspace` resource works differently. It expects the Claude Tag ID of the workspace, which starts with `slws_`, in its `id` argument. If all you have is Slack's ID, the data source for a single workspace, also named `anthropic_beta_claude_tag_slack_workspace`, has a `find_one_by` argument that looks up the `slws_` ID from Slack's own IDs.

Both resources use the beta Claude Tag API, available to Claude Enterprise organizations only.